128 KiB is the binary message size that an inspecting forward proxy has to permit for Claude Enterprise MCP tunnels. The proxy also cannot delay binary messages, pings, or pongs, cannot alter `X-Relay-*` or `Authorization` headers, and has to let the HTTP/1.1 WebSocket upgrade through. These rules cover `elm.relay.anthropic.com` and `maple.relay.anthropic.com`, where every call shares the WebSocket connection opened by the tunnel client.